Each small change to his team's chain of model calls forces an engineering manager into days of rework, and he wants evidence from a company that switched to a different foundation.

AirOps offers one account. The company built its agent runtime on the Claude Agent SDK, a collection of tools that helps developers build agents on top of Claude Code. In Anthropic's AirOps case study, CEO Alex Halliday said that previous orchestration frameworks were brittle: setup decisions sometimes required full refactors, and testing different configurations took enormous effort. He then compared the two: "Development with the SDK was straightforward and more powerful. Time to quality went from 60 hours to 5 hours." The figures are Halliday's own report about AirOps' work. The case study also says that AirOps went from initial SDK prototype to production in weeks.